A machine on which the model carries out offensive or agentic work cannot police its own outbound connections under Red Team Access or Specialized Access in Anthropic's Cyber Verification Program. The allow-list that limits its outbound traffic has to be enforced somewhere off the host, and that traffic has to be logged. An on-host allow-list is acceptable only for a workstation used solely for interactive prompting, and only if the agentic work runs inside a sandbox unable to alter the list. These rules form the Network Egress requirement.